An engineer maintaining a large wrapper of custom code around his agents wondered whether newer models would need less of it. Optiver's experience, told in Anthropic's case study on the trading firm, bears on the question. In September, Optiver moved to more complex exchange connectivity components, using Claude Code with Claude Fable 5, Fable 5.1 and Opus 5.5, plus skills from Agent Workbench, Optiver's internal AI platform. In that work Claude reduced manual testing, found bugs and read exchanges' developer documentation. The case study calls Fable the clearest step up. It kept going when testing hit infrastructure problems, and it followed the team's skills without the heavy harness needed in Optiver's May pilot, which ran on Claude Opus 4.6 and then Opus 4.7.